An immigration clinic supervisor has one student who needs to start a case memo and a docket whose upcoming dates she wants to see at a glance. In Anthropic's claude-for-legal legal-clinic plugin, each need has its own command. For the memo, `/legal-clinic:memo` builds an IRAC scaffold: it hands the student the structure of the memo and a list of research gaps to fill. Its pedagogy default is "guide." For the calendar, `/legal-clinic:deadlines` tracks deadlines across the active docket. It can show, for example, what falls due in the next 14, 7, 3 or 1 days, with warnings that follow the cadence the clinic uses.

```
/legal-clinic:memo
/legal-clinic:deadlines
```